Midway through registering a grant-writing assistant in the Claude Console, an administrator pauses. The aim is for nonprofits to pay for their own AI usage, and she wants to know which setting gives her product permission to charge them.

She is creating an OAuth app for Linked billing, a beta Claude API feature in which customers pay through their own Claude organization. Under **What the app can do**, she makes sure **Bill and link to organizations** is selected. That option grants the `billing:attribution` scope, and this scope is what lets the app bill customers.

An agreement follows. She selects the checkbox **I accept Linked Billing Terms on behalf of** her organization and clicks **Continue**. The terms being accepted are the Linked Billing Beta Terms, at https://www.anthropic.com/legal/linked-billing-terms.